**Quoted arguments in `.cmd` and `.bat` helper scripts on Windows**

On Windows, a credential helper for Claude Desktop on 3P (third-party mode) that is written as a `.cmd` or `.bat` file gets every argument enclosed in double quotes. The arguments are the entries that an administrator listed in `inferenceCredentialHelperArgs`, passed one per entry and in order. A script that needs the value without the quote characters strips them by reading the argument with this form:

```bat
%~1
```